**Q: I'd like my own Claude Code settings for this one repo, but I really don't want to push them onto my teammates. Is there a spot for that?**

Use `.claude/settings.local.json`. It holds your personal settings for that one project and uses the same JSON format as `settings.json`. The file is gitignored when Claude Code saves a setting to it; in any case, keep it out of your commits. In settings precedence it ranks above the team's `.claude/settings.json` and below the `--settings` flag and managed settings. For most single-value keys, such as `model`, your value therefore beats the team file's, while most lists, such as `permissions.allow`, merge across files.